`oss-review`, the open source license skill in the ip-legal plugin of Anthropic's claude-for-legal repository, handles three scopes. A dependency list (`package.json`, `requirements.txt`, `go.mod`, `Gemfile`, `Cargo.toml`, `pom.xml`, a lockfile, or an SBOM in SPDX or CycloneDX format) has every entry classified and the obligations rolled up. A single library is classified and its transitive dependencies are walked if available. For outbound code that the team plans to open-source, Claude checks what is embedded directly and transitively, whether the chosen outbound license is compatible with all embedded licenses, and whether the LICENSE / NOTICE files are correct.